The `custom_id` field is how a Message Batches API result gets tied back to the request that produced it. Result order is not guaranteed to follow submission order, so position in the list is unreliable. No two requests in the same batch may share a `custom_id`. Values that carry meaning, such as `product-4812-description` for a catalog item, make the match simpler than arbitrary labels do.